Working out what you think, or rehearsing something, calls for a partner that talks back, and in Claude that is voice mode, a spoken conversation. Getting down a message whose content is already settled calls for dictation, where speech becomes text in the message box. The desired result is a second test. A person who wants readable, reusable text from Claude should dictate, while a person who wants a conversation should open voice mode.